On Monday morning, a school's timetable-drafting agent has a request from Friday that neither started nor failed. The developer had only set up alerts for errors, so nothing warned anyone.

No error was coming. In Claude Managed Agents (beta), a session on a self-hosted environment that stays queued simply waits rather than failing, and it means that no worker is claiming work. The queue statistics show the state:

```
GET /v1/environments/{environment_id}/work/stats
```

Two fields matter here. `workers_polling` counts workers that have polled in the last 30 seconds, and `depth` counts items waiting to be claimed. They suit liveness and backlog alerts respectively. Make the call from monitoring tooling outside the worker host, using your organization API key, because setting `ANTHROPIC_API_KEY` on the worker host exposes that credential to agent tool calls.